**Q: Was CodeRabbit's approach built on Claude from the very start? I thought they went straight to it.**

No, other approaches came first. Anthropic's case study on CodeRabbit, an AI code review platform, says the company experimented with rule-based systems and basic machine learning models before adopting Claude. Its starting observation was that traditional code review tools weren't keeping pace with modern development velocity. Those experiments led CodeRabbit to conclude that it needed an AI solution that could truly understand three things: code semantics (what the code means), programming patterns and developer intent. CodeRabbit then evaluated multiple AI models and selected Claude from among them.